An IT administrator chose an older Opus version for the whole company and doesn't want Claude Code inviting employees to upgrade at launch. She had drafted an email telling everyone to decline.

Where the pin lives decides this. On Google Cloud's Agent Platform (formerly Vertex AI), Claude Code offers to update an older pin when the project can invoke the newer version, but it skips these pins:

* A pin in the `env` block of managed settings.
* On v2.1.354 or later, a pin in the `env` block of project settings, local settings or settings passed with `--settings`.
* On v2.1.354 or later, a pin whose `VERTEX_REGION_CLAUDE_*` variable (the per-model region override) names a region other than `global`, the default region or the newer version's region.

She can put the pin in managed settings:

```json
{
  "env": {
    "ANTHROPIC_DEFAULT_OPUS_MODEL": "claude-opus-4-8"
  }
}
```